**Reference card: plain value, wrapper, pointer or empty struct? Managed Agents calls in the Anthropic Go SDK**

Four shapes recur in the Claude Managed Agents calls found under `client.Beta` in the Go SDK (`github.com/anthropics/anthropic-sdk-go/v2`). Mixing them up is easy, so this card sets them side by side.

*Wrapped values.* The fields of `anthropic.BetaAgentUpdateParams` use helper functions. `Version` is written as `anthropic.Int(agent.Version)`, holding the number the agent already has, and a changed field such as `System` is written with `anthropic.String(...)`. The agent ID is not in that struct; `client.Beta.Agents.Update` takes it positionally, right after `ctx`.

*Pointers inside unions.* A union struct has one `Of...` field per variant, and you fill the one you mean. A user message for a session is the `OfUserMessage` variant of `anthropic.BetaManagedAgentsEventParamsUnion`, passed to `client.Beta.Sessions.Events.Send` with the session ID. Its `Content` is a slice of unions too, and the text inside is a bare string with no wrapper:

```go
Content: []anthropic.BetaManagedAgentsUserMessageEventParamsContentUnion{{
    OfText: &anthropic.BetaManagedAgentsTextBlockParam{
        Text: "Review the auth module",
    },
}},
```

*Empty params.* Archiving needs nothing beyond the agent ID, yet the params argument is still passed. The call yields a result and an error:

```go
_, err = client.Beta.Agents.Archive(ctx, agent.ID, anthropic.BetaAgentArchiveParams{})
```

*A single return value.* `client.Beta.Agents.Versions.ListAutoPaging` hands back an iterator alone, so `iter, err :=` is the wrong left-hand side. The error is collected once the loop has ended:

```go
iter := client.Beta.Agents.Versions.ListAutoPaging(ctx, agent.ID, anthropic.BetaAgentVersionListParams{})
for iter.Next() {
    fmt.Println(iter.Current().Version)
}
if err := iter.Err(); err != nil {
    panic(err)
}
```